Overnight, a data analyst's report agent read one large file after another until the request grew too big. The script died with a stack trace, and the notes and token counts gathered so far were lost.

The agent loop in the Claude Cookbook context engineering notebook guards against this by wrapping the Claude API call and catching `anthropic.BadRequestError` from the Python SDK:

```python
try:
    if betas:
        response = client.beta.messages.create(**kwargs)
    else:
        response = client.messages.create(**kwargs)
except anthropic.BadRequestError as e:
    hit_limit = True
    print(str(e)[:200])
    break
```

The loop treats the error as an exceeded context window or a similar input-too-large error. It sets the `hit_limit` flag and breaks out instead of crashing. The function then still returns its session result, including the messages, notes and per-turn token counts. With this pattern, the analyst can check `hit_limit` in the morning to see that the run stopped early.